**Q: If a device logs `lam_vm_edr_extension_install_completed` from Claude Desktop, can I mark it as protected by our EDR sensor?**

No. Treat that event as a report from Claude's virtual machine, not as proof that an EDR (endpoint detection and response) sensor is protecting the device. It means one narrow thing: the package's `install.sh` exited with code 0 at that start of the VM. It tells you nothing about what the script actually did, and nothing about whether the sensor is still running afterwards. The attributes on the record have the same weakness, because the VM reports most of them about itself, and root inside the VM can report anything. The same caution applies to the failed event, `lam_vm_edr_extension_install_failed`.